`anthropics/claude-quickstarts` on GitHub contains, in its `browser-toolset` folder, an example driver for the beta browser toolset in Anthropic's SDKs. A driver is the code that operates the browser for Claude. The example comes in two languages, Python and TypeScript, and it controls Chromium through the Chrome DevTools Protocol (CDP). It is an example only and isn't production code.